An online furniture store sorts thousands of product listings into categories with Claude Haiku 5.5 (`claude-haiku-5-5`). Each answer is one word, and the developer sees no need for reasoning before it. Her requests say nothing about reasoning, yet it still happens.

Claude Haiku 5.5 uses adaptive thinking, in which Claude determines when and how much to think, whenever the `thinking` parameter is omitted. Turning it off in the Claude API's Messages API takes an explicit `disabled` type at `high` effort or below:

```json
{
  "model": "claude-haiku-5-5",
  "thinking": {"type": "disabled"},
  "output_config": {"effort": "low"}
}
```

Effort is the thinking-depth setting in `output_config`, and the levels that qualify are `low`, `medium`, and `high`. Claude Opus 5 (`claude-opus-5`) follows the same rule: `disabled`, at `high` effort or below. If the store switches to Claude Sonnet 5 (`claude-sonnet-5`), `thinking: {"type": "disabled"}` turns thinking off there too.